**`AnthropicBedrockCredentialsHelper.FromEnv()` in C#**

`AnthropicBedrockCredentialsHelper.FromEnv()` provides the credentials from which the C# `AnthropicBedrockClient` (namespace `Anthropic.Bedrock`) is constructed for Claude on Amazon Bedrock (`bedrock-runtime`). It is awaited, with a `?? throw` fallback for missing credentials. These default credentials resolve the region from `AWS_REGION`. A US regional request follows:

```csharp
using Anthropic.Bedrock;
using Anthropic.Models.Messages;

AnthropicBedrockClient client = new(
    await AnthropicBedrockCredentialsHelper.FromEnv()
    ?? throw new InvalidOperationException("AWS credentials not configured.")
);

var response = await client.Messages.Create(new MessageCreateParams
{
    Model = "us.anthropic.claude-opus-4-6-v1",
    MaxTokens = 256,
    Messages = [new() { Role = Role.User, Content = "Hello, world" }],
});
```

Models numbered 4.6 or lower don't support the latest SDK's default API version, `2026-10-21`, on Bedrock and can return a 400 error, so pin an earlier SDK version.